**Q: One of our EFS customers holds their own key and their own storage bucket. At what point in onboarding do I set those up? I assumed it had to come first.**

It comes later. When you onboard a customer to Enterprise Frontier Safeguards (EFS), the standard flow opens with three steps: check eligibility, create and mark the user profile, and wait for Anthropic's approval. For a customer who holds their own key and bucket, setting up that bucket and key is the next task after the approval step.

To see whether approval has arrived, retrieve the user profile with `GET /v1/user_profiles/{id}` and look at `programs.efs.status`, where `active` means approved. This extra setup task applies only to customers who hold their own key and bucket.